`passively-stop-share` is emitted by the Zoom Video SDK for Web when the local user is forced to stop sharing their screen. The payload is the reason. In the partner-built Zoom plugin, the `ScreenShareManager` example class, which tracks outgoing sharing in an `isSharing` flag, listens for this event, logs the reason and sets the flag back to false.

```javascript
this.client.on('passively-stop-share', (payload) => {
  console.log('Forced to stop sharing. Reason:', payload);
  this.isSharing = false;
});
```